Lower running costs, easier debugging and clear metrics linked to business outcomes are the benefits that Anthropic attributes to simple agent systems; the savings come from using fewer tokens and less compute. For these reasons it suggests that a team's first agents have a single purpose and do that one thing well, with sophistication added gradually as requirements change. The principle appears in the guide "Building effective AI agents" under the name "Start simple, scale intelligently."